**Which error codes should I handle when writing an RBAC Group's Claude Code settings?**

I already catch the group-not-found and order-limit cases. What else can come back?

**Answer:** For `POST /v1/organizations/claude_code/managed_settings/rbac_groups/{rbac_group_id}`, read `error.details.error_code` in the response body. Five more codes arrive with HTTP 400:

- `cmek_feature_unsupported`
- `cmek_key_disabled`
- `request_body_timeout`
- `settings_document_limit_exceeded`
- `settings_history_limit_exceeded`

One arrives with HTTP 403: `sandbox_egress_restricted`. The two you already handle are `rbac_group_not_found` (404) and `rbac_group_order_limit_exceeded` (400). The general Claude API HTTP errors can occur too, so keep a fallback branch. These codes are for the Claude Code Managed Settings API, a beta offered to Claude Enterprise organizations only.